A freelancer is given access to a ski resort's AWS account to build a trail-conditions summarizer with Claude on Amazon Bedrock. The account exists and programmatic access is configured, but the AWS CLI on her machine is years old and has never held these credentials.

Getting the command line ready takes three steps. First, she installs AWS CLI version `2.13.23` or newer; an older copy falls below the required minimum. Second, she configures credentials, either with the AWS configure command or by opening **Command line or programmatic access** in the AWS dashboard and following the directions in the modal window. Third, she confirms that the credentials work:

```bash
aws sts get-caller-identity
```

With the CLI prepared, the next task is installing an SDK: one of Anthropic's client SDKs, which support Bedrock, or an AWS SDK such as `boto3`.